**Opening every Unix socket in the TypeScript Agent SDK sandbox**

Instead of naming Unix socket paths one at a time, a TypeScript Agent SDK sandbox can open all of them with a single switch. On Linux the grant is wider, since it extends to VM sockets, the `AF_VSOCK` family. Because a socket such as `/var/run/docker.sock` can bypass sandbox isolation, this is a broad permission, and it is `false` by default. The switch belongs to `SandboxNetworkConfig`, under `sandbox.network` in the options of `query()`, and its name is `allowAllUnixSockets`.